**Smallest Java fix for an `X-Api-Key` proxy**

*Do I have to write an interceptor to get `X-Api-Key` back after upgrading the Java SDK? Hoping for something shorter.*

One builder call is enough. In the Anthropic Java SDK for Claude API version `2026-10-21`, `apiKey` on `AnthropicOkHttpClient.builder()` sends the key as `Authorization: Bearer <key>`. To put the key in `X-Api-Key`, set that header yourself with `putHeader`:

```java
AnthropicClient client = AnthropicOkHttpClient.builder()
    .putHeader("X-Api-Key", apiKey)
    .build();
```

Use `putHeader` instead of `apiKey`, so remove the `apiKey` call from the builder chain. This is for a proxy or gateway that reads `X-Api-Key`. The Claude API itself accepts a key in either header.